**Q: I changed the guest policy for our whole Slack workspace this morning and nothing happened. Then someone posted in a channel and their Claude session ended. Are those related?**

They could be. With Claude Tag (its API is a beta for Claude Enterprise organizations only), changing `guest_policy` at the workspace level ends no session right away. The effect can arrive later: in a channel that inherits the workspace's policy instead of storing its own, a session can end when it next receives a message. That matches the sequence you describe.

A change made on a channel works differently. It can end that channel's running sessions in the background, without the response waiting for them.